An organization's workspace or project IDs are among the values gathered when a plugin is customized for it. Suggested places to find them are admin or setup documentation, along with searches for bookmarked links or for integrations that already exist. The advice is given under "Finding Organization Values" in `search-strategies.md`, a reference of the cowork-plugin-customizer skill in Anthropic's knowledge-work-plugins repository.